# Where the data goes in a batch script

Tool results take one of two paths on the Claude API. With direct tool use, each result passes through the model. With programmatic tool calling, which requires the code execution tool at `code_execution_20260120` or later, results go to code that Claude wrote and that runs in a container. The batch-processing-with-loops pattern relies on the second path.

Consider a revenue comparison in which `query_database` is a tool supplied by the client:

```python
regions = ["West", "East", "Central", "North", "South"]
results = {}
for region in regions:
    rows = json.loads(await query_database({"sql": f"<sql for {region}>"}))
    results[region] = sum(row["revenue"] for row in rows)

top_region = max(results.items(), key=lambda item: item[1])
print(f"Top region: {top_region[0]} with ${top_region[1]:,} in revenue")
```

Each `await` passes a dict of inputs and receives a JSON string, which `json.loads` turns into rows. The rows shrink to one sum per region, and the sums shrink to a single printed line. Large result sets are handled in code, so Claude receives a conclusion instead of raw records and fewer tokens are spent. Five regions would otherwise cost five model round trips. The loop needs one, and the same reduction from N to 1 holds for N items.

Printed output comes back in a `code_execution_tool_result` block. A completed run of a similar script that ranks customers is reported this way:

```json
{
  "type": "code_execution_tool_result",
  "tool_use_id": "srvtoolu_abc123",
  "content": {
    "type": "code_execution_result",
    "stdout": "Top 5 customers: [...]",
    "stderr": "",
    "return_code": 0,
    "content": []
  }
}
```

The `tool_use_id` links the report to the `server_tool_use` block that ran the script, and `stdout` holds whatever `print` wrote.